# Forum thread: "Why do I now have three summarizer agents?"

**kenji_r:** I manage Claude Managed Agents with `ant apply` (`ant` CLI 2.18.0). My workspace shows three agents called Summarizer plus an environment I don't recognize. I built the first agent in the Console, wrote a matching file, applied it from my laptop, and then set up CI with `ant apply --yes .`.

**oona:** The second agent comes from that matching file. `ant apply` has no way to adopt a resource created elsewhere, whether in the Console, through an SDK or with `ant beta:agents create`. A file describing it creates another one.

**kenji_r:** And the third?

**oona:** Is `claude-lock.json` in git? The first run writes it in the directory where you ran the command, and it is what lets the next run update the same resources instead of creating duplicates.

**kenji_r:** It's untracked on my laptop.

**oona:** Then CI never saw your IDs. Run from the repo root and commit that file. The CI job should also run in the directory that holds `claude-lock.json`, which is normally the root.

**marek:** For the mystery environment, check whether the repo has a conda `environment.yml`. Its name matches what a directory walk looks for. Kubernetes `deployments/` folders and Claude Code plugins collide the same way.

**kenji_r:** There's one under `notebooks/`.

**marek:** A walk of `.` applies look-alike files anywhere in the repo. Name the resource directories your project really has:

```sh
ant apply --dry-run agents environments   # pull requests
ant apply --yes agents environments       # push to the default branch only
```

**kenji_r:** Changed the job and committed the lock file. The next dry run listed only the files I wrote.